**Where Claude keeps what it knows during a Claude Code session**

What scrolls past in the terminal during a Claude Code session is not the full picture of what Claude has in view. Some material is held without ever being displayed, alongside the user's instructions, every file Claude has read, and Claude's own earlier replies. The store for all of this session knowledge is called the context window.